Once an agent has declared an MCP server, the credentials for that server's URL are supplied by the Managed Agents session. They are kept in a vault (a credential store), and the PHP code that creates the session lists the vault's ID in `vaultIDs`. One import in this Claude PHP SDK beta flow is easy to get wrong: despite its name, `BetaManagedAgentsAgentParams` comes from `Anthropic\Beta\Sessions`, not from the `Anthropic\Beta\Agents` namespace.

```php
use Anthropic\Beta\Sessions\BetaManagedAgentsAgentParams;

$agentRef = BetaManagedAgentsAgentParams::with(id: $agent->id, version: $agent->version);

$session = $client->beta->sessions->create(
    agent: $agentRef,
    environmentID: $environment->id,
    asyncTools: ['type' => 'enabled'],
    vaultIDs: [$vault->id],
);
```